A community theatre's rehearsal helper loaded forty play scripts in its first week, and nobody had asked a question yet. The volunteer developer braced for a bill, saw none for that work, and wondered when the charges would start.

With Claude Platform's Files API, which stores files for later reference by `file_id`, the file operations themselves are free. Uploading the forty scripts, listing them and deleting the ones no longer needed all cost nothing; in the TypeScript SDK these are `client.files.upload`, `client.files.list` and `client.files.delete`.

Charges begin when a script's content is used in a Messages API request. An actor who asks Claude about Act Two causes the referenced file's content to be billed as input tokens. The theatre's budget should therefore be built around the messages that use scripts, since the number of uploads adds nothing to it.